**Does unreadable reasoning in the history cost anything?**

No. If a fallback, a router or a rollback sends a conversation to a model that can't read some of the earlier reasoning, the API discards those parts without billing them, so pass along the whole history unchanged. What survives depends on the pair of models. With Claude Sonnet 5.6 as the target, reasoning written by Claude Haiku, Claude Sonnet or Claude Opus at version 5.5 or earlier carries over, and reasoning from any other model, Claude Opus 5.6 included, does not. The units being kept or dropped are thinking blocks.